When you upgrade a Ruby project that uses the Vertex or Bedrock client to the Claude Ruby SDK release for API version `2026-10-21`, search the code for references to those clients' default version constants. Both are gone in that release. The removed names are `Anthropic::BedrockClient::DEFAULT_VERSION` on the Bedrock client and `Anthropic::VertexClient::DEFAULT_VERSION` on the Vertex client.